The table component in the artifact style of Anthropic's Small Business plugin uses hairline row dividers and no heavy grid. Numbers are right-aligned in `--font-mono`, the monospace font token, in cells marked `class="num"`. To handle width, the table is wrapped in `.table-scroll`. The currency in this example shows the shape only.

```html
<div class="table-scroll">
  <table>
    <thead><tr><th>Customer</th><th>Amount</th><th>Days overdue</th></tr></thead>
    <tbody>
      <tr><td>Corwin & Bay</td><td class="num">USD 1,240</td><td class="num">14</td></tr>
    </tbody>
  </table>
</div>
```